**Paging through sessions and handling git worktrees**

To fetch past sessions a page at a time in the Python Agent SDK, combine a maximum count with a number to skip: these are the `limit` (default `None`) and `offset` (default `0`) arguments of `list_sessions()`, and skipping counts from the start of the sorted results. If the requested `directory` sits inside a git repository, sessions from every worktree path are included, because `include_worktrees` is `True` unless changed.

```python
from claude_agent_sdk import list_sessions

page = list_sessions(
    directory="/path/to/project",
    limit=20,
    offset=40,
    include_worktrees=False,
)
```